# Troubleshooting: A Managed Agents Workflow Run That Doesn't Appear to Start

**Applies to:** dynamic workflows in Claude Managed Agents (beta; the SDK sets the `managed-agents-2026-04-01` header on `client.beta.{agents,sessions}.*` calls). A workflow run is work with many pieces that the session's agent starts, and its events appear on the primary thread's stream.

**Symptom: `workflow_run.created` arrived, but nothing says the run is executing.**
Creation and execution are separate moments. The `created` event gives you the `workflow_run_id` (prefixed `wrun_`), a `name` that the model wrote or the server assigned, a `description` that is `null` if the workflow supplied none, and `phases`. A status event follows it. `workflow_run.status_running` is sent only when execution begins, and that can be a while later, so a gap by itself is not a fault.

**Symptom: the first status event is `workflow_run.status_idle`.**
A run that is idle from the start might report this event before any `status_running`. `idle` is the name of the paused state. Reaching the session budget is one cause, but the payload holds only `workflow_run_id` and gives no reason. Runs that the budget paused resume when you raise or remove the budget. The absence of this event proves little, because a pause after an interrupt might not send it.

**Symptom: no run was created at all.**
Look for `workflow_run.error`. Besides reporting errors in existing runs, it reports starts that the server refused, and its `workflow_run_id` is `null` when no run was created. A handler that files events by run id can easily lose this one. Read `error.type` and `error.message`, which are the same fields that an ended run's `result.error` has. The type `max_workflow_runs_error` means the start came at the limit of open runs, which is 10 by default. No other event carries that error type, and it always comes with a `null` id.